Survey responses that need summarizing, a chart to go with them and an equation to work through can all be handled without adding a package. For the analysis Claude can draw on pandas, numpy, scipy, scikit-learn or statsmodels. For the chart there are matplotlib and seaborn, and for the math there are sympy and mpmath. These libraries come pre-installed in the Python environment of the code execution tool, the Claude API's server-side tool for running code in a sandboxed container.